**Alive on the wire, going nowhere**

Traffic on a streaming connection does not prove that an eval case is progressing. A stream can hang while keepalives continue to arrive without end, so a timer that measures idleness never fires and the worker remains tied up. Eval harnesses for Claude API applications need a limit that counts total elapsed time for the case regardless of what the stream sends. That limit is the hard per-case wall-clock ceiling.